**An older gateway won't start after load-test settings are added**

A Claude apps gateway replica running a Claude Code version before v2.1.282 refuses to start if its `gateway.yaml` contains the load-testing key. This can happen when the configuration changes before all replicas are upgraded, or when a rollback leaves the newer configuration in place. Avoid the first case by finishing the upgrade on each replica before editing the file, and the second by deleting the block ahead of the rollback. The key in question is `load_test_mode`.